A valid repository URL that Claude still cannot access most likely points to a private GitHub repository. How to resolve it depends on your role. If you are a GitHub administrator, you can grant access yourself, either to every repository or to specific ones. Otherwise, you ask your GitHub organization's administrators by sending a request. Both routes start by following the link to the Claude GitHub App.